Foremen dictate end-of-day notes, and a construction management app has Claude Sonnet 5.5 turn them into lengthy JSON site reports. On busy days a report ends partway through an array. The developer finds the structured outputs troubleshooting entry "The JSON is cut off" and is about to budget for double the expected output because a note there suggests it.

That note wasn't written for this model. Three notes in the entry describe only models later than Claude 5.5: the one on leaving room for twice the output, the one on output that the response doesn't return, and the one on stopping before the limit. Claude Sonnet 5.5 falls in the earlier group, with Claude Mythos Preview and all models numbered 5.5 or lower. When diagnosing the truncated reports, the developer should set those three notes aside unless the app moves to a later model.